**What `cache_control` does on a summary block**

`cache_control` marks a breakpoint for prompt caching in the Claude Messages API, and it can be set on the `compaction` block that on-demand compaction returns (beta header `compact-2026-09-04`, select models). Set there, it places the cache breakpoint after the summary. The block is the signed summary that goes first in `messages`, replacing the messages it summarizes, so the breakpoint sits between the summary and the turns that follow it.